`x-should-retry: true` and `x-should-retry: false` lead to different actions only after a re-upload to the Claude Plugins API has also returned `registration_pending` (files stored, skills not fully registered with claude.ai). With `true`, the server treats the failure as temporary: wait for the time in `retry-after` and upload once more. Every upload stores another version, so set a limit of your own and stop there. With `false`, stop and contact support with the `request_id`.